**Retrieval-Augmented Generation: The Core Idea**

Retrieval-augmented generation (RAG) finds the parts of a document that bear on a person's question. The Claude Academy course "Building with the Claude API" reduces the technique to three activities: text is converted into numbers called embeddings, those numbers are stored efficiently, and mathematical similarity is used to locate relevant content when a user asks something.

The course implements this in five steps:

1. Chunk the text by section.
2. Generate an embedding for each chunk.
3. Create a vector store and add each embedding to it.
4. Generate an embedding for the user's question.
5. Search the store to find the most relevant chunks.

A small illustration shows what happens at question time. A user's query is embedded as the pair "0.1, 0.89" and sent to the vector database, which is the store that holds the embeddings. The database responds with the stored vector that is "closest" to the query, which in the course's illustration is "0.295, 0.955".

That answer has little use as a pair of numbers. The application needs the passage that produced the vector, so each embedding is saved together with its original chunk text, or at minimum with a reference to that text. When a search succeeds, the words can then be returned.

The five-step version has limits. It works well for basic cases, but there are scenarios in which it doesn't perform as expected, and the course follows it with improvements meant to make the RAG system more robust and accurate.